# The Watchlist Skill in the Common Room Plugin

The watchlist skill belongs to the partner-built Common Room plugin in the anthropics/knowledge-work-plugins repository on GitHub. Its job is to monitor a seller's accounts and champions for whatever changed since the last check, rank the items that need action, and hand off the follow-up. The changes it looks for are intent and web visits, score jumps, new people engaging, hiring and news, opportunity changes, buyers who left, and champions who joined a new company.

A seller reaches the skill with ordinary requests. The listed trigger phrases are "what changed on my accounts", "anything new on my accounts this week", "which of our champions changed jobs", "watch these accounts", "track my champions" and "what should I work on today".

The work begins with Step 0, which fetches the `Me` object and settles whether the watchlist covers accounts, champions or both. Accounts default to "My Segments" or to the accounts that the seller owns, though the seller can name a segment or a list of domains instead. The accounts are sorted by the lead score the seller uses. Claude is told to list the available scores with objectType LeadScore, to ask once if the right one isn't obvious, and to reuse the answer.

The same `Me` object supplies what the skill calls company context: what the user's company sells and who it sells to, known as its ICP. `Me.company` gives the company's name, domains and a summary. When it is empty, the fallback is to look the company up as an Organization, then to search the web, and finally to ask the user once per session. Company context is loaded only for a step involving fit, ICP or positioning, and plain lookups go without it.